`GET /health` is the liveness endpoint of the research-agent container image in the hosting example of Anthropic's claude-cookbooks repository (`claude_agent_sdk/hosting/`). The image listens on port 8000, and a request to this path returns status 200 with a small JSON body. The endpoint is there for orchestration, as a check that the server is alive.

```
GET  /health
     → 200 {"status": "ok"}
```